# How to keep an MCP tool response under a character limit

These steps come from the Node/TypeScript MCP Server Implementation Guide (SDK v2) in the mcp-builder skill of Anthropic's anthropics/skills repository.

1. **Set the cap.** Define a `CHARACTER_LIMIT` for tool responses. The guide calls 25,000 characters a good default.

2. **Measure the right string.** Check the length of the text that the tool sends, not an intermediate value. Pretty-printing and the page fields add characters, and they count.

3. **Drop items and keep the text whole.** The guide says never to cut text. Returning fewer items leaves the JSON text matching `structuredContent`, the result's structured data, and leaves `next_offset`, the field that says where the next page starts, pointing at the first omitted item.

4. **Halve and re-render until it fits.** In the guide's loop, `render(users)` builds the page and its text in the requested format:

```typescript
let users = data.users;
let result = render(users);
while (users.length > 1 && result.text.length > CHARACTER_LIMIT) {
  users = users.slice(0, Math.ceil(users.length / 2));
  result = render(users);
}
```

A list of 20 users would shrink to 10, then 5, 3, 2 and 1, stopping as soon as the text fits or a single user remains.

5. **Derive the paging fields from the list being returned.** The guide's pagination code uses the length of that list:

```typescript
const nextOffset = offset + users.length;
const hasMore = data.total > nextOffset;
```

It then adds the field with `...(hasMore ? { next_offset: nextOffset } : {})`, so `next_offset` appears only when results remain. Each call to `render` rebuilds the page, so a shorter list yields a smaller `next_offset`.